The Android Reference Map in the Zoom plugin, a partner-built Claude plugin in Anthropic's knowledge-work-plugins GitHub repository, includes a "Crawl Coverage Snapshot" for the Zoom Meeting SDK on Android. The snapshot counts the pages captured from each of the map's two sources. It records `70` docs pages and `1003` API reference pages. The docs source is https://developers.zoom.us/docs/meeting-sdk/android/, while the API reference source is https://marketplacefront.zoom.us/sdk/meeting/android/index.html.